**Short list, please: resource types for a team workspace plus CI identity?** Anthropic Terraform provider, GitHub Actions, Claude API.

Five types cover it:

- `anthropic_workspace` creates the team's workspace.
- `anthropic_service_account` creates the identity that CI acts as.
- `anthropic_workspace_service_account` gives that account the developer role in the workspace.
- `anthropic_federation_issuer` registers GitHub's OIDC issuer.
- `anthropic_federation_rule` sets which workflow runs may authenticate, and with what scope.

The issuer and the rule together let the team's GitHub Actions workflows act as the service account with no stored credential. Anthropic's example of this setup is based on `organization/federated-ci` in the `anthropics/terraform-provider-anthropic` repository. These are organization resources, so sign in with `ant auth login --profile admin --scope org:admin` before applying. If your organization already has a GitHub Actions issuer, import it instead of creating another.